Thirty seconds is the longest the Claude Cookbook's Python instant compaction recipe waits for an in-progress background summary when compaction is triggered before any session memory exists. If no thread is running, or the wait ends with nothing stored, the summary is generated on the spot with a blocking Claude API call, so the user waits and the swap loses its instant quality. This should not normally happen; the fallback is a safeguard inside `compact()` on `InstantCompactingChatSession`.

```python
self._update_thread.join(timeout=30.0)  # wait for a live background update
# if memory is still None:
self.session_memory = self._create_session_memory(self.messages)
```